**Q: What data does the ap-processor skill pull off each bill, and what happens when something isn't printed?**

For every bill, the ap-processor skill in Anthropic's Small Business plugin extracts:

- Vendor name as printed, plus the matched vendor record in the ledger
- Invoice number
- Invoice date
- Due date, or terms if only terms are printed
- Subtotal, tax, freight or delivery, and total
- PO number
- Line items: description, quantity, unit price and extended amount
- Remit-to details, when they differ from the vendor on file

A missing value stays blank. The skill's rule is "Empty is a valid value; invented is not," so a bill without a PO number gets an empty PO field and not a made-up one.